The Managed Agents resource types in the Anthropic Terraform provider, which is in beta, include these eight:

- `anthropic_beta_agent`
- `anthropic_beta_environment`
- `anthropic_beta_vault`
- `anthropic_beta_vault_credential`
- `anthropic_beta_memory_store`
- `anthropic_beta_memory`
- `anthropic_beta_deployment`
- `anthropic_skill`

They manage agents, environments, vaults and their credentials, memory stores and memories, deployments, and skills. The list isn't exhaustive: the Terraform Registry page for `anthropics/anthropic` lists the remaining resource types along with the provider's data sources.